**Error: "Claude Code does not support 32-bit Windows"**

This error reflects Claude Code's requirement for a 64-bit operating system, but it can also show up on a 64-bit machine. The Windows Start menu has two PowerShell entries, `Windows PowerShell` and `Windows PowerShell (x86)`. The x86 entry runs as a 32-bit process, and running the installer from it triggers the error even though the operating system itself is 64-bit. Seeing the message therefore doesn't prove that your edition of Windows is unsupported.